A project-scoped install of Anthropic's privacy-legal plugin may be limited to reading files in the current directory, which matters to anyone whose documents are in Downloads, Documents or Dropbox. So when the working directory sits inside a project, Claude is told to give a single heads-up and ask for a decision before proceeding. The user either pauses to reinstall user-scoped (see QUICKSTART.md) or continues and moves files into the folder. Nothing is said if the working directory is the home directory. The claude-for-legal cold-start-interview skill calls this its install scope check.